The `org:admin` access token authenticates Admin API requests for customer-owned storage on Google Cloud Storage, which is part of the Enterprise Frontier Safeguards (EFS) beta on Claude Platform and stores a workspace's Sealed Safety Data in your own bucket. This token is short-lived. If one of these requests comes back with a 401 error, get a new token. That advice is the same for cURL, the `ant` CLI and all the Anthropic SDKs.